An event-planning company is deciding where to host its Claude-powered agenda writer, and one requirement is that a scheduled job can fetch the cases Anthropic sends for review, whichever host wins.

That job would call the Safety Cases API, which lists, reads, and responds to those cases (Safety Cases). It is offered in beta on three platforms: the Claude API, Claude Platform on AWS, and Claude Models on Google Cloud (Anthropic managed). Any of the three satisfies the requirement, with beta status in each.

Two steps are identical across them. The Compliance API, of which the Safety Cases API is a part, has to be turned on before anything else. After that, the job sends the `anthropic-version` header on every request it makes. Credentials and base URLs differ by platform.